**`clearWebView` in the Zoom Layers API**

`clearWebView` is one of the capabilities that a Zoom app using the Layers API lists in `zoomSdk.config()`, and its spelling is camelCase with a capital "V". The Layers API reference in the partner-built Zoom plugin (anthropics/knowledge-work-plugins) flags a gotcha about it: one config example in the official guide writes the name as `clearWebview`, with a lowercase "v". The reference tells developers to use the form that matches the actual method name.

```javascript
'drawWebView', 'clearWebView',
```